The Windows fleet at Grace's accounting firm has no Git, and her team automates everything in PowerShell. She wants a checker to approve or stop tool calls in Claude Desktop on 3P without leaving that shell.

A hook runs at a set point in a session, and a `PreToolUse` hook can let a tool call go on or block it. To keep one in PowerShell, Grace sets these fields:

```json
"shell": "powershell",
"onFailure": "block",
"command": "& \"C:\\path\\guard.exe\""
```

The command starts the program with the call operator, `&`. The program must be the last thing that the command runs, and its stderr must not be redirected. In a `PreToolUse` hook, the program exits with 0 to let the tool call go on and with 2 to block it; a `.ps1` script does so through its own `exit 0` or `exit 2`. Grace doesn't end the command with `exit $LASTEXITCODE`.